Bringing your own server certificate or your own certificate authority (CA) to a Claude Enterprise MCP tunnel removes one credential from the handover. In every case the engineer tells the Owner whether that credential is required. When it is, there are two lifetimes: the 1-day default, or 7 days picked under **Expires in**. The credential is the setup token, which lets its holder add or revoke a CA on the tunnel, and the Owner issues it in claude.ai through **Setup tokens** > **Create setup token**.